**crm-autopilot: fallback when no event is named**

The crm-autopilot skill in Anthropic's small-business plugin shows a fallback in its log-call example for requests that name no specific event. When the user says only "Log this call.", the skill picks the most recent completed meeting in the last 24 hours. Since that choice is inferred, the example has Claude confirm it before going further: "Logging the 'Acme — technical deep dive' call from 10:00am this morning — correct?" The event details are read after the user confirms. The meeting in that prompt is sample data.